An invite's status, a document's download link, a signing link and a document itself each have a matching retrieval tool that Claude can use during electronic-signature work. In that order, the tools are `get_invite_status`, `get_document_download_link`, `get_signing_link` and `get_document`. All four are supplied by the SignNow MCP server, which gives Claude a direct connection to the user's SignNow account.